**An empty amount field on the Linked billing approval page**

An amount field that starts empty, next to an option labeled **Continue without a limit**, is what a customer meets when a spend cap isn't required. The customer can pick a monthly amount with no practical upper bound, or go without one, and can remove a cap in the Claude Console. These freedoms apply while the Linked billing app (Claude Platform OAuth, beta) is live, and not while it is in testing, in review, or not approved.